**Why interrupting a stubborn session can backfire**

An agent can respond to a queued message again if you interrupt its session during cleanup after a self-hosted Claude Managed Agents database restore. The temptation arises because sessions that ended since the backup need archiving and previously deleted ones need deleting again, yet `running` sessions accept neither, and `idle` sessions holding a queued message may decline to be archived. Instead of interrupting, pause the agent that the session belongs to, wait for its status to be `paused`, and repeat the request.